**The "legacy Claude in Slack bot is retired" notice**

A Slack notice saying that the legacy Claude in Slack bot is retired can appear when you mention `@Claude` in a channel. It means the channel still uses the version labeled **Legacy (disabled)** and not Claude Tag. The fix belongs to your Claude admin, the person who manages your organization's Claude account at claude.ai, so send the notice to them.